Fast mode for Claude Opus 4.8 was deprecated on October 30, 2026, and its removal date is November 30, 2026. After removal, a request to `claude-opus-4-8` returns an error if it sets:

```
speed: "fast"
```

Developers who want to continue using fast mode should migrate to Claude Opus 5.5. The deprecation concerns the fast mode option on Claude Opus 4.8.